**Choosing the color that represents a Workspace in the Anthropic Console**

A Workspace can be given its own color in the Anthropic Console at creation. The color is written as `#` plus six hex digits, at most 7 characters, matching `^#[0-9A-Fa-f]{6}$`. A value such as `#1a2b3c` fits the pattern, while the shorthand `#abc` and a code with no `#` do not. The Claude API's beta Create Workspace endpoint, `POST /v1/organizations/workspaces`, accepts the color in the optional `display_color` parameter.

```json
{
  "name": "Evals",
  "display_color": "#1a2b3c"
}
```